An engineer at a sales-training firm wants to read the instructions behind the shortcut his team types when building a meeting recorder. He searches the Zoom plugin's folder for standalone command definitions and is unsure where the workflow lives.

The "Unreleased" entries in the changelog of the partner-built Zoom plugin, in anthropics/knowledge-work-plugins, record that its command-style workflows were converted into `SKILL.md`-based workflows under `skills/`. The plugin is a Claude plugin for planning, building and debugging Zoom integrations, and each of its slash workflows is now implemented as a skill, with a `SKILL.md` file in its own folder.

His shortcut, `/build-zoom-bot`, builds bots, recorders and real-time meeting processors, and its file is the first path below. Other workflows follow the same pattern:

```
skills/build-zoom-bot/SKILL.md
skills/setup-zoom-oauth/SKILL.md
skills/debug-zoom/SKILL.md
```